The official MCP Registry excludes two high-stakes kinds of use in the Prohibitions that its Terms of Service set for Model Context Protocol (MCP) developers. First, the Registry may not be used for any activity in which its use or failure could lead to death, personal injury or environmental damage. Second, it may not be used to process or store any data subject to the International Traffic in Arms Regulations, which the U.S. Department of State maintains. The Registry is currently in preview.